**Q: Why does the gap analysis skill make Claude research first? Couldn't it just draft from what it already knows about privacy law?**

The reg-gap-analysis skill in the privacy-legal plugin of Anthropic's claude-for-legal repository gives two reasons for checking currency. New state laws come online each legislative session, and regulators issue interpretive guidance that shifts what "compliance" means for a given control.

So the skill tells Claude to research the currently operative requirements for each relevant regulation category before drafting the gap analysis, and to cite primary sources. Where a rule can't be confirmed, the instruction is to flag the uncertainty for attorney verification rather than assert the rule.